**`ComponentTemplate` and `ComponentInstance` (email agent demo proposal)**

`ComponentTemplate` and `ComponentInstance` are two TypeScript interfaces in the undated UI state specification proposed for the Claude Agent SDK email agent demo, where components are React components that render stored UI state in chat. A template carries `id`, `name`, an optional `description`, and a `stateId` that says which UI state the component uses. An instance carries three required strings: `instanceId`, `componentId` and `stateId`.

```typescript
interface ComponentTemplate {
  id: string;
  name: string;
  description?: string;
  stateId: string; // Which UI state this component uses
}

interface ComponentInstance {
  instanceId: string;
  componentId: string;
  stateId: string;
}
```